**Q: Which Office-type formats does Anthropic ship Skills for in the Claude API? I assumed it was PowerPoint only.**

PowerPoint is one of four. Agent Skills add specialized expertise to Claude, and Anthropic provides these pre-built ones in the Claude API:

| Skill | ID | What it does |
|---|---|---|
| PowerPoint | `pptx` | Creates and edits presentations |
| Excel | `xlsx` | Creates and analyzes spreadsheets |
| Word | `docx` | Creates and edits documents |
| PDF | `pdf` | Generates PDF documents |

Choose by the work you need done: a slide deck calls for `pptx`, spreadsheet analysis for `xlsx`, revising a Word file for `docx`, and producing a PDF for `pdf`.